Someone at a 3D-printing service copied a small Python client that worked well for slicing models and now plans to point it at a tool that starts an expensive print, one that isn't on `always_allow`. The client fires the tool as soon as the agent asks:

```python
case "agent.custom_tool_use" if event.name == "start_print":
    threading.Thread(target=start_print, args=(event.id, event.input)).start()
```

This is a client for async tools in Claude Managed Agents (beta, header `managed-agents-2026-04-01`), which run a custom tool in the background while the conversation continues. The code never checks the call's permission outcome, and a client of that kind should be used only with tools on `always_allow`. That setting is the default for a custom tool created through the API, which covers the slicing tool if it was created that way and left unchanged. The print tool falls outside what this client is meant for.